Having the event stream open before the message leaves is a matter of indentation in Python. For a Claude Managed Agents (beta) session, nest the send call under the `with` statement that opens the stream, then loop over events and dispatch on their type with `match`. The outer call is `client.beta.sessions.events.stream`, and the nested one carrying the `user.message` is `client.beta.sessions.events.send`.

```python
message = {
    "type": "user.message",
    "content": [
        {
            "type": "text",
            "text": "Which contracts in /contracts have a change-of-control clause?",
        },
    ],
}

with client.beta.sessions.events.stream(session_id) as stream:
    client.beta.sessions.events.send(session_id, events=[message])
    for event in stream:
        match event.type:
            case "session.status_terminated":
                break
```